Some machines and assets cannot be shown on a plant's floor map with an OEE (overall equipment effectiveness) figure, and four counted lists below the map account for them. One covers what is not on the floor plan, a second what is on the plan with no data, a third the machines whose OEE is not computable (stating why), and a fourth those whose mapping is not confirmed. Printing these lists is the last step of every floor schematic run in `daily-production-report`, a Claude for Manufacturing skill.